A translation agency's developer plans a drift check: fetch the key that Claude uses for the job-tracking service and compare it with the copy in the vault. That comparison can't be built on the Claude Tag API (beta, Claude Enterprise organizations only), because none of its responses holds the secret.

What comes back for a Bundle credential is a `bundle_credential` object with `id`, `bundle_id`, `display_name`, `allowed_hosts`, `path_prefixes`, `auth`, `read_only`, `last_used_at`, `created_at` and `updated_at`. For a `bearer` credential, `auth` shows the type and the header names without their values:

```json
"auth": {
  "type": "bearer",
  "headers": [{ "name": "Authorization" }]
}
```

On a credential that was just created, `last_used_at` is `null`. The check can still compare hosts, paths and header names with what the agency expects.